**Decision guide: does the Rate Limits API fit the job?**

The Rate Limits API is the Claude Admin API feature that exposes the rate limits of an organization and its workspaces to code. Match your need to a case below.

**You want a one-time look at your limits.** The Rate limits page in the Claude Console shows the same information that the API returns, so either will answer the question.

**Your gateway or proxy enforces limits locally.** Use the API. Fetch the values when the service starts and refresh them on a schedule, since hardcoded numbers go stale when Anthropic adjusts limits.

**You want to know how much headroom remains.** Two APIs are involved. The Usage and Cost Analytics API supplies past usage, and the Rate Limits API supplies the configured limits to compare it with.

**Your automation provisions workspaces.** The API can set and clear a workspace's rate limits, replacing manual edits in the Console. It can also audit whether existing overrides agree with what the automation expects.

**You need to know where a workspace's limit comes from.** Read `source` on each limit value from the workspace endpoint. In the default response it is always `{"type": "workspace"}`, since only overrides stored on the workspace are returned. With `include_inherited=true`, values passed down from the organization appear too, marked `{"type": "organization"}`.

**You run on Claude Models on Google Cloud (Anthropic managed).** Reading limits works there. Call the read endpoints with that platform's base URL and credentials, which take the place of `https://api.anthropic.com` and an Admin API key.